# Case study: two organizations after an acquisition

A consulting firm bought a smaller agency, and each kept its own Claude Enterprise organization. The firm's controller wanted every claude.ai project in both to carry a project tag, a label such as `cost_code` set to `CC-2075` that reports use to total usage and cost. The firm already set such tags from its billing system through the Admin API for project tags, which is in beta.

The first plan was to add the agency's project IDs to the firm's existing job. Each of those requests would have failed with a `404` error. The project tag endpoints refuse a project that belongs to a different organization, for reading as well as for setting, so the agency's projects had to be tagged from the agency's own organization.

That raised the question of access. The API is open only to eligible Claude Enterprise organizations, so the controller asked the agency to check its own standing against the Claude Help Center article "Track spend by cost code with project tags" (https://support.claude.com/en/articles/18251257-track-spend-by-cost-code-with-project-tags). The agency qualified. Its administrator asked which setting enabled the feature and learned that none exists: eligibility brings access with nothing to turn on. An agency owner then created the `cost_code` tag key in claude.ai.

A last issue came from the agency's tidy-up before the sale, when it had archived some client projects and deleted others. The archived ones took tags normally. The deleted ones returned `404`, and the endpoints offered no way to view or change their tags. Since a tag counts only from the moment it is set, the controller had the team tag active projects first.